**Why "sent N chars" doesn't guarantee a copy over SSH**

A remote Claude Code session reached by SSH has no way to run a clipboard utility on your local computer. When you are outside tmux and either select text in fullscreen rendering or run `/copy`, Claude Code hands the text to your terminal, which decides whether to place it on the clipboard. The handoff is an OSC 52 escape sequence. Seeing `sent N chars via OSC 52`, or the message from `/copy`, doesn't prove the text got through.